The quick-setup job for Claude Code in GitLab CI/CD (beta) is named `claude` and lives in `.gitlab-ci.yml`. It runs in the stage `ai` on the image `node:24-alpine3.21` and sets `GIT_STRATEGY: fetch`. Two rules match pipelines whose source is `web` or `merge_request_event`. The rules can be adjusted for manual runs, merge request events, or web/API triggers when a comment contains `@claude`. The excerpt omits the `before_script` and `script` sections.

```yaml
stages:
  - ai

claude:
  stage: ai
  image: node:24-alpine3.21
  rules:
    - if: '$CI_PIPELINE_SOURCE == "web"'
    - if: '$CI_PIPELINE_SOURCE == "merge_request_event"'
  variables:
    GIT_STRATEGY: fetch
```